The founder of a small recruiting startup wants each recruiter to authorize the product to act for them in Zoom. Before writing code, he has to register something on Zoom's side and wants to know what to prepare.

He needs an OAuth app for User OAuth 2.0, the method for applications that act on behalf of individual users. As the Zoom plugin's Authentication Guide in Anthropic's `knowledge-work-plugins` repository describes it, he goes to the Zoom App Marketplace at `https://marketplace.zoom.us/`, clicks Develop → Build App, and selects OAuth. He then configures three things: the redirect URI or URIs, the required scopes, and the app information. The redirect URI deserves care, because the `redirect_uri` sent later in the authorization URL must match a registered URI.